**Why Claude Code still prompts after a hook approved the call**

A permission prompt or denial can appear in Claude Code even though a `PreToolUse` hook approved the tool call. Check whether a deny or ask rule matches, since those rules apply regardless of hook output. The call might also be a read from a network path, an action no mode auto-approves, or a tool marked `always_ask` by an Agent SDK app that the permission mode did not approve. With `ExitPlanMode` or `AskUserQuestion`, the cause can be a missing `updatedInput`. These are the exceptions to `permissionDecision: "allow"`.